**Q: Claude Design previews run actual code. Could a prototype get at my Claude login or mess with the editor?**

No. Code running in a Claude Design project preview cannot reach your Claude account, your login, or the editor.

The protection comes from where previews run. Each one loads inside a sandboxed iframe, a restricted frame embedded in the page, and that frame is served from a separate content domain operated by Anthropic. The sandboxing also helps every project preview stay in its own space, apart from other previews. Who may open a preview is handled by a second mechanism: short-lived signed tokens that Claude re-checks against your sharing permissions each time.